**Three feature requests for a tenants' association tool**

Residents' committees use a Claude-powered service that turns each recorded meeting into a summary. The backlog holds three popular requests: a field where the secretary rewords the summary instructions, a way to type changes such as "expand the part about the roof," and a chat window beside the summary.

Each request matters for how Claude Platform classifies the product. Offerings are promptable or non-promptable depending on what end customers can do. A meeting recap is promptable if end customers can get open-ended output by tailoring the instructions in their own words, by prompting edits to the recap, or by opening a chat. One of the three is sufficient.

The service remains non-promptable if only the developer writes the instructions and committees cannot add to or change them. Shipping any backlog item that yields open-ended output means classifying the product as promptable.